A developer at a meal-kit delivery company wants to route failing security controls to two queues: one for admins who fix settings and one for people who handle sign-offs. She searches the JSON for a property saying which type each control is and finds none.

The Claude Compliance API's security posture response (`GET /v1/compliance/organizations/{organization_id}/security_posture`) has no field that names a control's kind, whether automatic, manual or information-only. The status `failed` can occur on both automatic and manual controls. For a control with that status, a `current_value` of `null` marks it as manual.

```python
def queue_for(control):
    if control["status"] != "failed":
        return None
    return "sign-offs" if control["current_value"] is None else "settings"
```

This Python rule holds only for `failed`. Under other statuses, a `null` `current_value` can also mean that no value was read.